The default for `--max-idle` is `60s`. This `ant` CLI worker flag, used with self-hosted Claude Managed Agents (beta), is the time that the worker waits while a session is idle. When the time runs out, `ant beta:worker run` exits and `ant beta:worker poll` moves on to the next work item. Idle time with a `requires_action` stop reason does not count. A value of `0` turns the timeout off. With an `--on-work` script, `poll` ignores the flag, so pass it to the `run` command that the script starts.

```bash
ant beta:worker run --max-idle 0
```